An engineer is moving a log-analysis service from the Claude API to Amazon Bedrock. He copied the old settings across, including the model name `claude-mythos-5-1`, and a reviewer has asked whether that string is still right.

It needs to change. Claude Mythos 5.1 has prefixed model IDs on Amazon Bedrock, and there are two, depending on which Bedrock platform the service uses:

| Platform | Model ID |
| :--- | :--- |
| Amazon Bedrock | `anthropic.claude-mythos-5-1` |
| Amazon Bedrock (bedrock-runtime) | `global.anthropic.claude-mythos-5-1` |

If the service uses bedrock-runtime, the ID starts with `global.anthropic.`. On the platform listed simply as Amazon Bedrock, it starts with `anthropic.`. The unprefixed `claude-mythos-5-1` belongs to the Claude API, Microsoft Foundry and the two Google Cloud offerings. Claude Mythos 5.1 is restricted to organizations verified through Anthropic's verification programs.